While planning a vegetable bed, a retired teacher got an answer in the Claude iPhone app that pointed to a gardening website. It showed a small logo, a heading, and a few lines of text, but no photo. He wondered whether something had failed to load, and whether the words came from the website.

Nothing had failed. What he saw was a link card, one of the card types with which the Claude iPhone and Android apps can answer. A link card loads only the site's icon. It does not load the page or the page's image, which explains the missing photo. The title and text on the card are written by Claude. Link cards work the same way on the web.